For a new nightly job, a data engineer called Kwame wants a dedicated account in his company's Claude API organization. He also wonders whether a teammate has already made one he could reuse.

The Claude API's service account endpoints answer both questions. List Service Accounts shows what exists, and Create Service Account makes a new one:

```
GET  /v1/organizations/service_accounts
POST /v1/organizations/service_accounts
```

The path is the same for each; `GET` lists and `POST` creates.

Kwame should note the credential rule before calling either. Admin API keys are not accepted here. Both endpoints require an OAuth access token with the `org:admin` scope, and there are two sources for it: the command `ant auth login --scope org:admin`, or a workload identity federation (WIF) rule. Anthropic points to its guide "Manage WIF with the Admin API" for more.